Christfried Focke, Chief Scientist at AppFolio, described the company's AI history in Anthropic's case study of its Claude deployment. "We've been investing in AI for over five years now, starting with traditional ML," he said. Focke added that about three years before he spoke, AppFolio had started investing in a platform approach intended to democratize AI across all its product development teams.